Creating, changing, approving and paying are four actions that Claude is unable to take in Ceviche, a finance operations platform covering bills, approvals and allocations for venture funds and fund administrators. The reason is the design of the plugin that gives Claude access to those books: every tool in Ceviche MCP is read-only.